With her annotated atlas cleaned and trimmed to variable genes, a rotation student is ready to train something that will label new cells. She assumes the cell type names go in from the very first training run.

In the label transfer workflow of the scvi-tools skill, found in the bio-research plugin of Anthropic's knowledge-work-plugins repository, they do not. The reference model, scANVI, is built by first training an unlabeled scVI model, and scANVI is initialized from that model afterward. The atlas `adata_ref` is registered with its raw `counts` layer and its `batch` column, and the scVI model is created with `n_latent=30` and trained with `max_epochs=200`.

```python
import scvi

scvi.model.SCVI.setup_anndata(
    adata_ref,
    layer="counts",
    batch_key="batch"
)

scvi_ref = scvi.model.SCVI(adata_ref, n_latent=30)
scvi_ref.train(max_epochs=200)
```

The trained `scvi_ref` is the starting point for scANVI.